The `audit` object is the part of `waypoints/decision.json`, the final decision record in Anthropic's Prior Authorization Review Skill, that describes the review itself. It sets `reviewed_by` to "AI-Assisted Review" and stores a `review_date`. `turnaround_hours` is a float, `confidence` is HIGH, MEDIUM or LOW, and `auto_approved` is a true/false flag. In the skill's schema it appears as:

```json
  "audit": {
    "reviewed_by": "AI-Assisted Review",
    "review_date": "...",
    "turnaround_hours": float,
    "confidence": "HIGH/MEDIUM/LOW",
    "auto_approved": true/false
  },
```